`organization_not_eligible` means Anthropic doesn't offer customer-owned storage, part of Enterprise Frontier Safeguards (beta), to your organization. The error's `message` either explains why or asks you to contact your Anthropic account team. A related code, `grant_required`, means Anthropic hasn't approved your organization to use customer-owned storage. Both can appear in `error.details.error_code` when the Admin API rejects the registration of an External Storage, Anthropic's record of your bucket.